**How far does an account-wide role pattern reach?**

Consider an AWS account holding a build role, a reporting role and an inference role, where only the inference role should call the Claude API. If the Workload Identity Federation rule accepts `arn:aws:iam::123456789012:role/*` as its `subject_prefix`, all three roles qualify, along with every other role in the account. Whoever can assume one of them can get a federated Anthropic token. The place to prevent this is the rule's `match` block, which should be narrowed until it fits the intended workload.